**Worked example: one product photo and the request "make a UGC video"**

Suppose a user uploads a single product photo and asks for a UGC (user-generated content style) video set in a kitchen. Claude is following the QuickDesign CLI skill, the `quickdesign` skill in the anthropics/claude-plugins-community repository.

The words "UGC video" do not say whether anyone speaks, and the skill forbids choosing silently. Claude calls the `AskUserQuestion` tool, offering a spoken clip with a draft 4-8 word hook or a silent clip with post-overlay text, and recommends the better fit. The user picks spoken but has no script, so Claude drafts 4-12 seconds of dialogue and shows it in the plan summary. The skill warns that skipping this step, and sending an action prompt with no quoted speech, returns silent video or model-babbled phonemes and wastes credits.

A second gap remains. A product photo alone is not enough, because the reference-to-video model Seedance 2.0 R2V needs the product, the creator and the location anchored by references. According to the skill, a creator given only in prose comes out of Seedance 2.0 R2V as a generic-looking person, usually a synthetic-feeling Caucasian woman in her 20s, in a scene resembling stock B-roll. Claude therefore asks about an avatar image and whether the user has a photo of the real kitchen.

With all three images in hand, each becomes its own `--reference-image`: product as `@Image1`, avatar as `@Image2`, scene as `@Image3`. The drafted line replaces the `...` in the skill's example call, whose prose holds only action and speech:

```bash
quickdesign video generate --provider seedance \
  --reference-image product.jpg \
  --reference-image avatar.jpg \
  --reference-image scene.jpg \
  --aspect-ratio 9:16 --duration 12 --resolution 1080p \
  -p '@Image2 in @Image3, holds @Image1 toward camera. She says: "..." No music score. No subtitles or on-screen text.' \
  -o seg1.mp4 --wait
```